# Comparison: building an invalidity chart and auditing a chart with /claim-chart

Anthropic's claude-for-legal repository includes the litigation-legal plugin, whose `/claim-chart` skill can build a patent invalidity chart or review a chart that already exists. Flags select the sub-mode:

```
/claim-chart --patent --invalidity
/claim-chart --patent --review
```

| | Invalidity (Step 6) | Review (Step 7, Audit) |
|---|---|---|
| Target | Prior art | The chart under review |
| Core test | §102 needs every element in a single reference; partial coverage across references is §103 | Each row is checked for a supported mapping, an accurate pin cite (pinpoint citation) and a fully accounted-for element |
| Further inquiry | §103 needs a primary reference, secondary reference(s) and a documented motivation under *KSR* | Claude identifies the strongest counter and the rebuttal opportunity for each row |

The two sub-modes also differ in what they surface. For §103, invalidity mode tells Claude to flag explicit teaching/suggestion/motivation, market or design-need motivation, reasonable expectation of success and secondary considerations. It adds flags for §101 (*Alice*, 573 U.S. 208 (2014); *Mayo*, 566 U.S. 66 (2012)), §112 ¶ 1 written description and enablement (*Amgen Inc. v. Sanofi*, 598 U.S. 594 (2023)), §112 ¶ 2 definiteness (*Nautilus*) and §112 ¶ 6 means-plus-function structure. Inequitable conduct, prosecution laches and assignor/licensee estoppel are unenforceability grounds marked as attorney-only flags. Review mode instead returns one of three verdicts per row, `supported`, `weak` or `unsupported`, together with the vulnerabilities of the chart.

One patent-mode guardrail covers both. Because Rule 11 and Patent Local Rules demand a reasonable inquiry and a non-frivolous basis for infringement and invalidity contentions, the skill says: "A chart out of this skill is a draft, not a contention."